**Keeping the Anthropic API key outside the agent container**

A team that prefers not to place its Anthropic API key inside the container can send model calls through a proxy that adds the key externally. In the Claude Agent SDK, the environment variable that routes calls to such a proxy is `ANTHROPIC_BASE_URL`. The alternative is to let the `claude` subprocess hold the key: pull it from a secret manager and provide it in the subprocess's environment, where it is read under the name `ANTHROPIC_API_KEY`.